**Anthropic's brand fonts and their fallbacks**

At 24pt and above, text counts as a heading and is set in Poppins, while body text is set in Lora. On a system that lacks them, Arial automatically stands in for Poppins and Georgia for Lora. Installing fonts is therefore optional, although having Poppins and Lora installed beforehand gives the best results. These typography rules are part of `brand-guidelines`, a skill (custom instructions for Claude) that Anthropic shows in "How to create Skills," an article from November 19, 2025.